**The signaling handshake signature in the Zoom plugin's RTMS bot example**

The handshake `signature` in the RTMS (Real-Time Media Streams) bot example of the Zoom plugin (anthropics/knowledge-work-plugins) is an HMAC-SHA256 digest written in hex. The signed string is `${timestamp}:${sessionKey}`, the timestamp comes from `Date.now()`, and the HMAC key is `WEBHOOK_SECRET_TOKEN`. It is computed for the signaling WebSocket connection.

```javascript
const timestamp = Date.now();
const message = `${timestamp}:${sessionKey}`;
const signature = crypto
    .createHmac('sha256', WEBHOOK_SECRET_TOKEN)
    .update(message)
    .digest('hex');
```